**Our MCP tunnel leak check in Claude Enterprise found nothing unfamiliar, but our own CA shows as revoked and calls are failing. A connect token leaked too. Which do we fix first?**

Fix the tokens first. When the check finds no unknown certificate or token but your own certificate authority (CA) was revoked, calls fail until the CA is replaced. The order is:

1. If a connect token leaked, have new connect tokens deployed.
2. Ask the engineer who runs the tunnel stack to follow the procedure "If the CA was revoked".

This case applies only because nothing unknown turned up. The Owner follows the first case that matches, and an unknown certificate or token comes earlier, leading to the compromised MCP tunnel response.